Claude Compliance API integrations link Claude to third-party security and compliance platforms. Anthropic's list of providers includes Check Point, Cloudflare, CrowdStrike, Datadog, Fortinet, IBM Guardium, Microsoft Purview, Netskope, Okta, Palo Alto Networks, Proofpoint, SentinelOne, Splunk, Wiz and Zscaler. These fifteen are a selection from the over 100 security and compliance providers from which Anthropic says integrations are available.